# How to broaden a search that returns too little

The search-strategy skill in the enterprise-search plugin (GitHub repository anthropics/knowledge-work-plugins) includes a procedure called query broadening. Claude is told to use it when its initial queries return too few results. Broadening means removing constraints from a query so that more items can match, and the skill fixes the order of removal.

1. **Drop date filters.** Search all time.
2. **Drop source or location filters.**
3. **Drop less important keywords.**
4. **Keep only the core entity or topic terms.**

Filters go before words, and dates go before every other constraint. The core subject of the query is what remains at the end.

The skill gives a sample progression in which the wording of a query widens in stages:

```
Original: "PostgreSQL migration Q2 timeline decision"
Broader:  "PostgreSQL migration"
Broader:  "database migration"
Broadest: "migration"
```

The first step sheds "Q2", "timeline" and "decision". The next swaps the product name for the general word "database". The last leaves a single term.

Broadening ties in with two of the skill's fallback rules for empty results, where a source means one connected tool such as chat or a wiki. If a single source returns no results, the skill tells Claude to try broader query terms, remove date filters and try alternate keywords. If all sources return nothing, the skill tells Claude to suggest query modifications to the user.